**Q: My Managed Agents event log has entries starting with `span.` and `workflow_run.` that my parser didn't expect. How many of those types are there?**

Twelve in total, in the Claude API's beta Managed Agents sessions. Five start with `span.`:

- `span.model_request_start`
- `span.model_request_end`
- `span.outcome_evaluation_start`
- `span.outcome_evaluation_ongoing`
- `span.outcome_evaluation_end`

Seven start with `workflow_run.`:

- `workflow_run.created`
- `workflow_run.status_running`
- `workflow_run.status_idle`
- `workflow_run.status_ended`
- `workflow_run.error`
- `workflow_run.phase_started`
- `workflow_run.phase_ended`

The List Events endpoint, `GET /v1/sessions/{session_id}/events`, returns all event types when `types[]` is omitted. If your parser only needs certain types, name those in the `types[]` query parameter.